**Giving the history of a bug**

What changed recently and what has already been attempted form the history of a bug. In a sample login failure, the trouble began after `npm update`, and the developer had restarted the database, checked the credentials, reinstalled `node_modules` and rolled back to an earlier git commit, where the issue persisted. Claude Code is then asked for the root cause and for a fix covering the database connection issue as well as potential authentication flow problems. This material ends the content-rich debugging prompt example in Anthropic's guide "Scaling agentic coding across your organization".